**For an Anthropic workspace's safeguards data, does "internal" always mean Anthropic's own storage?**

Not always. In the `anthropic_beta_workspace` data source of the Anthropic Terraform provider, `inference_data_privacy.safeguards_storage` describes the destination of data that Anthropic's safeguards systems retain. The `internal` option means that no External Storage is used. The data then goes to Anthropic's storage or, if you are on a cloud provider's platform, to that provider's storage. The `external` option works differently: it sends the retained data to the External Storage named by its `external_storage_id`. Whichever option you see, bear in mind that a recent change may not have taken effect yet.